**Q: I'm the IT admin rolling out the Claude for Microsoft 365 add-in so our lawyers can use Claude for Legal. We route through Bedrock instead of Anthropic's API. Does the legal repo cover that setup?**

The claude-for-legal README sends you to separate tooling for that case. IT admins who deploy the add-in against their own cloud rather than Anthropic's API are pointed to `claude-for-msft-365-install`. The README names three examples of "your own cloud": Vertex AI, Bedrock, or an internal gateway, so your setup is among them.

That tooling lives in a different GitHub repository, anthropics/financial-services, at https://github.com/anthropics/financial-services/tree/main/claude-for-msft-365-install.